For the most demanding reasoning in Cortex, the objective-setting interface of Netomi's ADX Studio, Netomi was working toward making Claude Fable the default, CEO Puneet Mehta said in a Q&A with Anthropic. Claude Fable 5.2 had led Netomi's five-model evaluation. Mehta also singled out a second model as a strong performer, noting that its speed and economics were attractive next to those of the models Netomi already used. That second model was Claude Opus 5.5.